User Authorization is Zoom's authorization code flow, which the zoom-oauth skill in the partner-built Zoom plugin (anthropics/knowledge-work-plugins) describes as the flow for apps that act on behalf of users. Its first step redirects the user to Zoom's authorize URL:

```
https://zoom.us/oauth/authorize?response_type=code&client_id={CLIENT_ID}&redirect_uri={REDIRECT_URI}
```

The user signs in and grants permission. Zoom then redirects to the app's `redirect_uri` and places the authorization code in a `code` query parameter:

```
https://example.com/?code={AUTHORIZATION_CODE}
```